Comments on generated files, lockfiles or vendored dependencies, and comments that repeat what CI checks (linting or spellcheck, for example), can be stopped by naming the paths and categories to skip. Where a path warrants some review but less than full scrutiny, raise the threshold with wording like "in `scripts/`, only report if near-certain and severe." Both kinds of instruction go in `REVIEW.md` for Code Review in Claude Code. Certain instructions work only from the root file on a protected default branch.